**Q: My colleague's Claude Science desktop app on a Mac ran in its own window while mine ran in a browser tab, and our updates worked differently. Why?**

On macOS, installing an update from inside Claude Science can switch the app from a browser tab to its own window, and each mode updates differently.

- **Browser tab:** the app checks in the background and shows **Update available** when one is ready. Choose **Restart to update** to install it.
- **Own window:** the app downloads updates by itself and installs them when you quit. For an immediate check, choose **Claude Science > Check for App Updates…** in the menu bar.

Both modes belong to the standalone desktop app, which has closed. Access ended on December 16, 2026 (January 8, 2027 for Enterprise), and Claude Science is now in Claude.